**My Meta VR app is throwing deprecated API warnings. Which skill in Claude's Meta VR plugin handles that?**

Use `hz-api-upgrade`. This skill, part of the Meta VR plugin in the Claude marketplace, upgrades Meta VR apps to newer versions of the Horizon OS SDK. The plugin's listing describes it as drawing on migration guides, replacements for deprecated APIs and a changelog. It names two occasions for the skill: updating SDK versions and fixing deprecated API warnings. Your warnings fall under the second, and the same skill applies if you move the app to a newer SDK release.